The BigID MCP connector is the connector component of the BigID plugin for Claude, where MCP stands for Model Context Protocol. The plugin's Claude marketplace listing shows it under "What's included" with the label "Bigid" and states that it connects to `bigid-mcp.bigid.cloud`. The listing describes it as the official BigID MCP connector, shipped alongside the plugin's skills.